When Claude Code refuses an SSH connection while adding a plugin marketplace from a self-hosted GitHub Enterprise Server instance (supported on Team and Enterprise plans), check whether the machine trusts that host yet. Git runs non-interactively under Claude Code, and hosts not listed in the `known_hosts` file are rejected. A command like the following succeeds only once the host is trusted:

```bash
/plugin marketplace add git@github.example.com:platform/claude-plugins.git
```

To sidestep `known_hosts` altogether, switch to the HTTPS URL of the repository and use a git credential helper.